**I added `deletion_protection = false` to my `anthropic_skill` in the same commit as a change that replaces it. Why is it still blocked?**

The Anthropic Terraform provider takes `deletion_protection` from state, not from the edit you just made, and state still says protection is on. One apply therefore can't both turn protection off and destroy the resource, and a replacement destroys the old skill.

Split the work in two. First apply only this line on the resource:

```hcl
deletion_protection = false
```

Then make the change that replaces or destroys the skill, in a later apply. Be sure you want that outcome: replacing an `anthropic_skill` deletes all of its versions. The same order applies to other protected resources, such as `anthropic_workspace`.